**Credentials in Claude apps gateway**

Claude apps gateway holds the upstream credential, meaning the API key or cloud credential for the model provider it forwards Claude Code requests to. That credential lives only in the organization's infrastructure. Developers authenticate through corporate single sign-on (SSO) with the organization's identity provider and get short-lived bearer tokens in return, so they do not hold API keys or cloud credentials themselves.